A business pulse report with no Watch List and the words "Gmail unavailable" in its appendix reflects a Gmail call that returned an error. Anthropic's business-pulse skill, in the Small Business plugin, notes that Gmail's authentication is flaky and instructs Claude to keep such an error out of the report's body. Claude is to drop the mail-based Watch List without comment and record the missing source only in the appendix. The skill labels this rule its Gmail fallback.